**`access_level` on scan project visibility changes**

`access_level` is an optional string field on the `claude_code_security_scan_project_visibility_updated` activity in the Compliance API feed, `GET /v1/compliance/activities`. It gives the level of access that organization members were granted to a Claude Code Security scan project, either `read_only` or `full`. The field is only set when the project was shared. An excerpt:

```json
{
  "type": "claude_code_security_scan_project_visibility_updated",
  "action": "shared",
  "access_level": "read_only"
}
```